# Worked example: a Multi Round-Trip Request in MCP revision 2026-07-28

A Model Context Protocol (MCP) client on specification revision 2026-07-28 sends a request over Streamable HTTP, and the server finds that it needs one more piece of information to process it.

**Step 1: the server asks through its result.** Under the previous approach, the server sent a request of its own, such as `elicitation/create`, `sampling/createMessage` or `roots/list`. Revision 2026-07-28 replaced that with the Multi Round-Trip Requests (MRTR) pattern (SEP-2322). The server returns an `InputRequiredResult`, whose `inputRequests` field holds the requests for the missing information. The result is marked this way:

```json
{ "resultType": "input_required" }
```

**Step 2: the client retries.** It gathers what was asked for and sends the original request again, this time with the answers in `inputResponses`.

**Step 3: the stream breaks.** Suppose the SSE (Server-Sent Events) response stream fails during that retry. The in-flight request is lost, because the revision removed stream resumability and message redelivery from Streamable HTTP, along with the `Last-Event-ID` header and SSE event IDs (SEP-2575). The client tries again with a new request that carries a new request ID.

**Step 4: the ordinary result arrives.** It is marked as follows:

```json
{ "resultType": "complete" }
```

Both fragments show only the `resultType` field, which the revision made mandatory on all results. One exception matters to the client: a server on an earlier protocol revision may omit the field, and the client MUST then read the result as `"complete"`.